**Q: I'm nervous about the Summarize options in Claude Code's rewind menu. Will they touch my files, or make Claude lose the details we discussed?**

Neither happens. The two summarize actions in the `/rewind` menu, **Summarize from here** and **Summarize up to here**, compress part of the conversation into a summary and leave files on disk exactly as they are. They aren't code restores.

The details aren't thrown away either. The original messages remain in the session transcript, which means Claude can still refer to them after the conversation has been summarized.